A host application can register all the skills in a Model Context Protocol server's listing without downloading a single `SKILL.md`. Each listed entry already carries the author's full YAML header converted to JSON, not a curated subset: the two fields that the Agent Skills specification mandates, `name` and `description`, plus anything else, untouched. SEP-2640, the Final Skills Extension proposal created 2026-04-23, calls this `skills/list` field `frontmatter`.

```json
"frontmatter": {
  "name": "pdf-processing",
  "description": "Extract, fill, and assemble PDF documents",
  "metadata": { "version": "2.1.0" }
}
```